`BetaUserProfilePolicyAttestation` belongs to the Claude API's beta User Profiles API, where platforms register their end customers as user profiles. It represents a recorded policy attestation together with how the platform established it, and it is a union of three shapes:

```
BetaUserProfilePolicyAttestation = BetaUserProfilePolicyAttestationListMatch or BetaUserProfilePolicyAttestationDefinition or BetaUserProfilePolicyAttestationUnspecified
```

The `type` field tells them apart and is `list`, `policy` or `unspecified`. More types may be added, so a `type` that the caller does not recognize should be treated as `unspecified`.